With a patent assessment in front of her, an outside counsel wants the document to end with clear options rather than trail off. The infringement-triage skill in the ip-legal plugin of Anthropic's claude-for-legal repository tells Claude to close with a next-steps decision tree, as defined in the `## Outputs` section of the plugin's CLAUDE.md file.

The tree has five default branches: draft the X, escalate, get more facts, watch and wait, and something else. The skill calls them "a starting point, not a lock-in," and directs Claude to customize the options to what the triage just produced. Her tree should therefore reflect her patent matter instead of repeating the defaults unchanged. Choosing among the branches stays with her; in the skill's words, "The tree is the output; the lawyer picks."